# Refactoring: A Reusable Python Helper for Google Credentials in Claude Tag

An administrator who adds the same kind of Google credential to several Bundles can wrap the Python SDK call in a function. The Claude Tag API is in beta and serves Claude Enterprise organizations only.

```python
from pathlib import Path
import anthropic

client = anthropic.Anthropic()

def add_google_credential(bundle_id, name, hosts, key_file, scopes):
    credential = client.beta.organization.claude_tag.bundles.credentials.create(
        bundle_id,
        display_name=name,
        allowed_hosts=hosts,
        auth={
            "type": "gcp_service_account_key",
            "key": Path(key_file).read_text(),
            "scope": " ".join(scopes),
        },
    )
    return credential.id

print(add_google_credential(
    "capp_011CZkZjLP1cWxj5EtMmdgbq",
    "Cloud Storage reports",
    ["storage.googleapis.com"],
    "service-account-key.json",
    ["https://www.googleapis.com/auth/devstorage.read_only"],
))
```

The helper passes the Bundle ID first, as `create` expects, and returns the new credential's ID.

Two conversions happen inside it. Callers give a file name, but `key` must be a string with the text of the Google Cloud service account's JSON key file, so `read_text()` loads it. Callers also give a Python list of OAuth scopes, while `scope` is a single value with spaces between the scopes, so the list is joined. Both fields are required.

The `name` argument passes straight into `display_name`, which is also required. It must fit on one line, must not be blank and must not contain `sk-ant-`.

A caller who inspects the returned credential finds `scope` in its `auth` but not `key`, which is secret. Helpers for other types meet the same pattern: responses omit `username` and `password` for `basic` and each header's `value` for `bearer`, while a header's `name` is kept.